**Should I plan chat and Cowork as two separate budgets?**

*I've always forecast our Claude Enterprise costs as one amount for chat and another for Claude Cowork. I assume that carries over to unified Claude?*

That split reflects the old setup, in which a member started in one product or the other. With unified Claude, every conversation begins in the same place and moves into agentic work when the task calls for it. Agentic work means Claude running code or working with files and returning finished work to review.

So your Claude Enterprise organization is budgeting for one mix of chat and agentic work. The tasks your members bring to Claude shape that mix, and because pricing stays usage-based, they shape your spend too.